An agency that builds agents for several breweries crams the client, purpose and owner of each runtime setup into one long label, like "hopworks-inventory-owner-dana-for-keg-counts". The labels have become unreadable.

The CreateEnvironment body in Claude Managed Agents (beta header `managed-agents-2026-04-01`) has separate places for that information. An environment is the resource that a session names in its `environment_id`. The body has four top-level fields: `name`, a required string; `description`, an optional string; `config`, which holds the environment type, networking and packages; and `metadata`, a set of key-value pairs.

```json
{
  "name": "hopworks-inventory",
  "description": "Used for keg-count agents",
  "config": {
    "type": "cloud",
    "networking": { "type": "unrestricted" },
    "packages": { }
  },
  "metadata": { "owner": "dana" }
}
```

In the Python and TypeScript SDKs, `client.beta.environments.create` sends this request and adds the beta header itself.